The `print-credentials` subcommand of `ant auth`, run with the `--access-token` flag, outputs one thing: the access token that belongs to the `ant` CLI's active profile.

```bash
ant auth print-credentials --access-token
```

Its output is what `curl` or another HTTP client sends to the Claude API as a bearer token in the `Authorization` header. Since the token follows the active profile, `ant auth status` is useful for confirming which organization and workspace the CLI is logged in to.